The SDK middleware, server-side fallback, and your own retry code are the three options for resending a request to another model after Claude Fable 5.2 refuses it. Server-side fallback has limits on status and platform: it's in beta, on the Claude API and Claude Models on Google Cloud (Anthropic managed). A related feature, fallback credit, refunds the prompt-cache cost of switching models.